**Flashcards: extended thinking in the Anthropic Ruby SDK**

Extended thinking is set with the `thinking:` argument of `client.messages.create`.

**Front:** Which models use `thinking: { type: "adaptive" }`?
**Back:** Fable / Mythos 5/5.1/5.2, Opus 4.6+ and Sonnet 4.6+.

**Front:** How does an older model get thinking?
**Back:** With `thinking: { type: "enabled", budget_tokens: N }`.

**Front:** On an older model with `max_tokens: 4000`, which budgets are valid: 800, 2000, 4000?
**Back:** Only 2000. The minimum is 1024, and the budget must be less than `max_tokens`.

**Front:** Where is `budget_tokens` deprecated rather than removed?
**Back:** On Opus 4.6 and Sonnet 4.6.

**Front:** Where does sending `budget_tokens` return a 400?
**Back:** On Opus 4.7+, Sonnet 5+ and Fable / Mythos 5/5.1/5.2.

**Front:** Claude Opus 5 receives `{ type: "disabled" }` at effort `xhigh`. What happens?
**Back:** A 400, and the same at `max`. Claude Opus 5 accepts it only when effort (`output_config.effort`) is `high` or lower.

**Front:** Does a lower effort let Claude Sonnet 5.6 accept `{ type: "disabled" }`?
**Back:** No. Thinking is always on for Claude Sonnet 5.6, Claude Opus 5.6 and Claude Opus 5.5, which return a 400 at every effort.

**Front:** How is reasoning told apart from the answer in the response?
**Back:** By block type. `:thinking` blocks expose `block.thinking`, and `:text` blocks expose `block.text`:

```ruby
message.content.each do |block|
  case block.type
  when :thinking then puts "Thinking: #{block.thinking}"
  when :text then puts "Response: #{block.text}"
  end
end
```